**Q: Claude Code plugin: hooks file plus one inline hook in the same manifest. Example?**

Give the `hooks` key in `.claude-plugin/plugin.json` an array. This one loads a file and also declares a `PostToolUse` hook that matches `Write|Edit` and runs a format script:

```json
{
  "hooks": [
    "./config/extra-hooks.json",
    {
      "PostToolUse": [
        {
          "matcher": "Write|Edit",
          "hooks": [
            { "type": "command", "command": "\"${CLAUDE_PLUGIN_ROOT}\"/scripts/format.sh" }
          ]
        }
      ]
    }
  ]
}
```

The inline entry is the bare event map. The file `config/extra-hooks.json` needs a top-level `"hooks"` wrapper, or it fails to load:

```json
{
  "hooks": {
    "PreToolUse": [
      {
        "matcher": "Bash",
        "hooks": [
          { "type": "command", "command": "\"${CLAUDE_PLUGIN_ROOT}\"/scripts/check-command.sh" }
        ]
      }
    ]
  }
}
```

If the plugin also contains `hooks/hooks.json`, Claude Code merges both entries with that file.